**Choosing how Claude checks its code runs**

Usage is a factor to weigh when deciding how Claude should check an analysis in a chat with Claude Science, which adds scientific research tools to Claude. A user who wants to start a check themselves, after Claude has run code, opens the chat's activity panel and runs the Reviewer. The other route is to turn on auto-review, and the tradeoff is that usage is drawn down faster with it on. Auto-review isn't available in Cowork tasks.